**Code review question: a PR appends queued chat input to the `tool_result` content for Claude Sonnet 5.5. Approve?**

Request changes. User text should never go inside a `tool_result` block. Claude Sonnet 5.5 is trained to resist malicious instructions that arrive through tool results, and this placement is the one it most often misreads as such an injection. The user's message can then be ignored or sent back for confirmation.

The fix is small. Deliver the queued input as a user turn: in the user message that carries the `tool_result` blocks, add a separate text block with the user's words, positioned after the last `tool_result`.